# Timeline: from `projectInstructions` to `instructionFiles`

The agents-md plugin, built into Claude Code, reads `AGENTS.md` as project instructions just as Claude Code reads `CLAUDE.md`. Its single option has had two names.

**At first.** The option was keyed `projectInstructions` and took `claude`, `agents-fallback`, `both` or `none`.

**Today.** The key is `instructionFiles`, with the values `claude-md`, `claude-md-or-agents-md` (the default), `claude-md-and-agents-md` and `managed-only`.

**While the new key reads as its default.** A value still stored under the old key is honoured for now, translated as follows:

| Stored under `projectInstructions` | Read as |
| --- | --- |
| `claude` | `claude-md` |
| `agents-fallback` | `claude-md-or-agents-md` |
| `both` | `claude-md-and-agents-md` |
| `none` | `managed-only` |
| anything else | `claude-md` |

The first `session.start` event of a load states in the transcript how the stored value was read.

**After the new key is set to a non-default value.** The old key is no longer read, and the transcript says to remove it. Changing the option reloads the module, and the new mode's files come with the next context built, whether that is the turn after the reload, a new conversation, `/clear` or a compaction.

The two keys treat unrecognised values differently. An unknown old value becomes `claude-md`, the mode in which the engine alone loads `CLAUDE.md` and the plugin adds nothing. It never becomes the default, which loads `AGENTS.md`. An unknown value typed by hand under `instructionFiles` does read as the default, after being reported once in the transcript.